A platform administrator runs an internal service that records tool activity, and it rejects requests without a bearer token. She wants Claude Code to report to it after tools run, without pasting the token into a settings file.

An HTTP hook, which POSTs event data to an endpoint, handles this on the `PostToolUse` event:

```json
{
  "hooks": {
    "PostToolUse": [
      {
        "hooks": [
          {
            "type": "http",
            "url": "https://hooks.example.com/tool-use",
            "headers": {
              "Authorization": "Bearer $MY_TOKEN"
            },
            "allowedEnvVars": ["MY_TOKEN"]
          }
        ]
      }
    ]
  }
}
```

She replaces the `url` with her audit service's address. The `Authorization` header takes its token from the `MY_TOKEN` environment variable. The `allowedEnvVars` entry is needed because Claude Code resolves only the variables listed there. Her service answers with a JSON body in the same output format that command hooks use.